Running the same tests twice, with no code change, gives a customer-survey summariser on the Claude API noticeably different scores. The script picks random survey responses each time, passes them to Claude in whatever order an unordered collection yields, and writes to a folder named after the current time.

All three habits add run-to-run variance that has nothing to do with the system under test. An eval needs a deterministic setup. The usual sources of noise are unseeded randomness, unordered iteration that reaches the model or the grader, timestamp-dependent paths, and stochastic simulators without a fixed seed. The developer should pin the seed used to pick responses, sort anything whose order matters before it enters a prompt, and remove the dependence on the clock from the path. For the model call itself, the eval uses the sampling parameters intended for production.